A Microsoft Purview label added to a document while Claude's task pane is open starts to count once the user comes back to the pane or reloads it. The label itself comes from the document on the device. Besides the open document, attached PDFs and attached files in current Office formats are checked as well. This is how Claude for Excel, PowerPoint, and Word carries out sensitivity label blocking for organizations on Enterprise plans.